**Refusal fallback middleware: two consequences of placement**

The client-side refusal fallback middleware (beta, Claude SDKs) retries refused requests, and where it's registered affects two things. First, registering it on the client lets it receive the request before a cloud platform's client rewrites it. Second, its retries travel only through middleware registered after it. Any middleware registered earlier never sees those retries.